**`slack_channels.retrieve` in the Python SDK**

`client.beta.organization.claude_tag.slack_channels.retrieve` is the Python SDK call for Get Slack Channel in the Claude Tag API, a beta for Claude Enterprise organizations only. It takes the channel's `slch_` ID and, called as shown, returns the channel's stored values. The example expects an Enterprise Admin API key in `ANTHROPIC_API_KEY`.

```python
client = anthropic.Anthropic()

channel = client.beta.organization.claude_tag.slack_channels.retrieve(
    "slch_011CZkZmRt4vNq8sHbYw2KdX"
)

print(channel.settings.enabled)
```